`disabledBuiltinTools`, the list of blocked built-in tools in Claude Desktop on third-party (3P) deployments, can name two tools whose purpose is worth knowing. `mcp__visualize__show_widget` draws charts, and `mcp__memory` is memory outside Code, one of the two parts of the app. The list does not stop all plugin code or hooks. When a hook calls a connector, that call is stopped only in Code.